A call to `/v1/messages` with `context_management` is how a developer gets the Claude API to remove old tool results or earlier thinking blocks before Claude receives the prompt. That combination, the Messages API endpoint plus `context_management`, is the entry point for context editing. The feature has beta status, so the `context-management-2025-06-27` header is required as well.